**Q: Minimum Go SDK versions for `image_dimensions_too_large`, `user_profile_cleared`, `api_key_requester_unconfirmed` and `organization_url_fetch_disabled`?**

A: The Anthropic Go SDK (anthropic-sdk-go) added these four error codes across three releases:

| Error code | Area | Version | Date |
|---|---|---|---|
| `image_dimensions_too_large` | API | 2.13.0 | 2026-11-20 |
| `api_key_requester_unconfirmed` | Admin API | 2.16.0 | 2026-11-30 |
| `user_profile_cleared` | workspace updates | 2.16.0 | 2026-11-30 |
| `organization_url_fetch_disabled` | API | 2.18.0 | 2026-12-03 |

The latest of the three releases was 2.18.0, so that version or a newer one is the minimum for having all four. If you need only the image code, 2.13.0 is enough.